**Q: Enabled unified Claude yesterday and I see no activity in analytics. Also, do our API keys need reissuing?**

Give it a little longer. The unified Claude experience for Claude Enterprise, which merges Chat and Cowork, has its own analytics dashboard under Analytics > Chat and Cowork unified, and new activity can take up to two days to show up there. A gap one day after enabling it falls within that window. As for keys, nothing needs reissuing. Your existing keys keep working with the Compliance, Analytics, Cost and Usage, and Admin APIs.